Healthcare workers are using Claude Code to make tools for patient care, and Anthropic presents examples of that work in a webinar offered on demand. Besides showing what these practitioners made, the program sets aside an open question-and-answer session in which Anthropic's Claude Code team takes technical questions on using the product in healthcare settings. Its title is "Claude Code for Healthcare: How Physicians Build with AI."